**Will my cloned TypeScript client end up with both a key and a token?**

*The parent was built with `apiKey`. If I call `withOptions` with a token, does it inherit the key and then blow up over having two?*

No. In `@anthropic-ai/sdk` v1, which uses Claude API version `2026-10-21`, a credential passed to `withOptions` takes the place of the one held by the client being copied. The copy authenticates with the token alone:

```typescript
const client = new Anthropic({ apiKey });
const tokenClient = client.withOptions({ authToken });
```

You no longer need `apiKey: null` next to `authToken`, so you can delete that line where older code has it. The `TypeError` for multiple credentials applies when two or more appear in the same `withOptions()` call.